**At what point do I give up on a Claude Tag API 503, and who gets the ticket?**

Stop once a limited run of retries with exponential backoff has failed, and then work through two causes.

First, if the request adds or updates something in a Claude Tag Bundle, ask your Anthropic account team whether your organization stores data outside the US. Such an organization gets a `503` whenever it adds a repository or plugin, and whenever it adds or updates a credential or domain entry.

Second, for a repositories request, check that no GitHub organization in the Bundle blocks Claude's GitHub App, for example with an IP allowlist.

Contact support if neither applies. The Claude Tag API is in beta and limited to Claude Enterprise organizations.